Rosa does the books for a small landscaping firm and keeps two Microsoft logins: the company one and her own Hotmail address. She wants Claude to dig through supplier emails in the company mailbox, but her sign-in keeps failing. Looking back, she realizes she picked the personal option and then typed her company address.

The Microsoft 365 connector is what links Claude to Outlook, OneDrive, SharePoint, and Teams. When it asks which account to connect, it offers **Personal account** and **Work or school account**, and each option accepts only that kind of account. A company login entered under **Personal account** won't work, and a Hotmail login won't work under **Work or school account**. After a failed sign-in, one check is whether the chosen option matches the account. Rosa starts over, selects **Work or school account**, and signs in with her company address.